**I turned on prompt logging in Claude Code's OpenTelemetry output and now the model's replies appear too. I assumed those were separate?**

They have separate switches, but one inherits from the other. `OTEL_LOG_ASSISTANT_RESPONSES` controls whether response text is included on `assistant_response` log events. When you leave it unset, Claude Code falls back to the value of `OTEL_LOG_USER_PROMPTS`, so enabling prompts enables responses too.

Set it to `0` to keep responses redacted even with prompt logging on, or to `1` to include them explicitly. Define it in your shell, user settings, or managed settings, because Claude Code ignores it in project and local settings.

```bash
export OTEL_LOG_USER_PROMPTS="1"
export OTEL_LOG_ASSISTANT_RESPONSES="0"
claude
```